A podcast tool streams long episode scripts from Claude and assembles each response with its own event parser. When a script is cut off, the parser stores the half-written text block as though it were finished.

With Resumable Messages, the Claude API beta enabled by the `resumption-2026-10-08` header, a long turn can pause and continue in a later request. Each request should be streamed, like other long requests. A parser that builds the response from stream events must leave a block out of `content` if that block closes with `incomplete: true`. The API replays incomplete blocks on resuming, so the client doesn't send them back.

An application on the SDK reads the final message instead. In Python, `stream.get_final_message()` on a `client.beta.messages.stream(...)` call returns it, with the same fields as a response without streaming.